**We use several of the claude-for-legal plugins. If I update our jurisdictions through Legal Builder Hub, I believe that reaches the other plugins too. Is that so?**

It does. Across Anthropic's claude-for-legal plugins, company name, industry, jurisdictions, practice setting and stage are kept in one shared file:

```
~/.claude/plugins/config/claude-for-legal/company-profile.md
```

The Legal Builder Hub `customize` skill tells Claude to write changes to any of those five fields into that shared file and to point out the wider effect. The note it prescribes reads: "This change affects all 12 plugins — any plugin that reads your jurisdiction footprint now sees [new value]." The bracketed part is filled in with the value you just set.